**I'm documenting our Claude Tag setup. How should I explain `read_only: true` on a credential to teammates?**

Describe it as a statement about management through the Claude Tag API: the API can read that Bundle credential but can't update or delete it, and people make those changes in claude.ai. The flag doesn't describe what Claude can do, so avoid wording such as "Claude has view-only access."

An `aws_sigv4` credential shows the difference. It is read-only because the API can't add that type, which tells you nothing about Claude's permissions at the service. To restrict what a secret allows, limit it at the service itself. Your notes should also mention that the Claude Tag API is in beta and restricted to Claude Enterprise organizations.